# Acceptance tests for an OTLP receiver that takes Claude API spans

Run these checks against a custom OTLP/HTTP receiver before registering it as a Claude API telemetry *destination* (the endpoint and credentials to which the API sends OpenTelemetry spans).

**Test 1: compressed body.** Send a protobuf request compressed with gzip, with `Content-Encoding: gzip` and `User-Agent: Claude-Platform`. This is the normal shape of a delivery, so the receiver should accept it.

**Test 2: plain body.** Repeat without compression. If the receiver ever answers a compressed request with `400`, `406`, `415` or `422`, the API resends those spans uncompressed right away, and usually leaves compression off for that destination for about a day.

**Test 3: speed under load.** Measure three times. The TLS handshake must complete within 5 seconds, and response headers must go out within 5 seconds, on every request. A whole delivery is cut off at 10 seconds, and an uncompressed resend is counted inside those 10 seconds.

**Test 4: overload response.** Saturate the receiver and note the status that it returns. The API retries later, a limited number of times, after `408`, `429` or `5xx`. It does the same after a timeout, an invalid address, or a connection, TLS or DNS failure. Nothing else is retried, so a busy receiver that answers `403` or `404` gets no second attempt.

**Test 5: repeated span.** Post one span twice. Export is at-least-once, so duplicates can occur in production. The pipeline passes if it keeps one record per pair of trace ID and span ID.